How far to rely on extractions from Luminance or Kira depends on the legal team's experience with the tool. That choice, called the trust level, is made at cold-start (the first-run setup of the corporate-legal plugin in Anthropic's claude-for-legal repository) and kept in `~/.claude/plugins/config/claude-for-legal/corporate-legal/CLAUDE.md`. The skill that applies this setting during QA, while having no part in choosing it, is `ai-tool-handoff`.